**Q: Does zero data retention control where Claude runs my requests?**

No, location and duration are separate topics for a Claude Console organization, the kind of organization used to build with the Claude API.

**Data residency** answers "where." It sets where inference runs, meaning where Claude processes requests, and where data is stored.

**Data retention** answers "how long." It concerns how long Anthropic keeps data, and zero data retention falls under this heading.

For a question about the place of processing or storage, look at data residency. For a question about the length of time Anthropic holds data, look at API data retention.